While planning a Windows kiosk app for a hotel lobby, Aiko wonders where the meeting video will physically be drawn. She has a window of her own and wants to know whether she must create and look after another one for the picture.

She doesn't have to. In Custom UI mode of the Zoom Meeting SDK for Windows, where the app provides the meeting window, the call `CreateVideoContainer(hParentWnd, rc)` makes the SDK create a child HWND (window handle) inside the parent window that she passes in. Her app never sees or manages this child directly.

The SDK owns the child window's WndProc, the procedure that handles its messages. It also binds a D3D11 (Direct3D 11) swap chain to that child and composites all video onto one surface. The Zoom plugin's Custom UI architecture page lists the child HWND as a key architectural fact.